A DevOps lead worries that an agent running shell commands might print out the credential her server uses to pick up jobs. In the OpenShell demo for Claude Managed Agents, found in `anthropics/claude-quickstarts`, that credential is the environment key. It is minted in the Console for the self-hosted environment, the work queue that the host polls for sessions. The environment key never enters a sandbox. Each worker, the `ant beta:worker run` process inside a session's NVIDIA OpenShell sandbox, gets its own session's token instead, piped to it over stdin. The key stays with the host, set as `ANTHROPIC_ENVIRONMENT_KEY` in `.env`. This differs from the plain `docker/` demo in the same directory, which uses the environment key everywhere, including inside its containers.